**Error codes `user_profile_not_billable`, `linked_billing_required` and their `402` counterparts**

These codes belong to Claude Platform OAuth linked billing (beta), where an app's Claude API requests are billed to a customer's organization:

| Status | Code |
| --- | --- |
| `403` | `user_profile_not_billable` |
| `403` | `linked_billing_required` |
| `402` | `linked_organization_spend_limit_reached` |
| `402` | `linked_organization_billing_unavailable` |

`linked_billing_required` is specific to organizations that Anthropic has limited to billing customers. On `/v1/messages`, read the code from `error.details.error_code`. The `/v1/chat/completions` endpoint doesn't send it.